A developer who wants only Claude Code, running through a Google Cloud project, can skip exporting the project ID and workspace ID in the terminal. Claude Code takes both values from its own settings file. Three steps remain, in this order: set the gcloud project, get `roles/claude.user` granted, and sign in with Application Default Credentials. Those are the first three of the four access steps for Claude Models on Google Cloud (Anthropic managed); the fourth, setting two environment variables, serves the SDK client.